Someone can do one department's work inside a claude.ai project that's tagged with another department's cost code, and Claude won't verify whether it fits there. The choice of project, and of the tags on it, rests with people. A chargeback based on the Usage and Cost Analytics API's reports by project and project tag thus relies on self-reported labels. Those reports are in beta and limited to Claude Enterprise organizations with access to project tags.